"AI Fluency: Framework and foundations" is the foundations course in Claude Academy's AI Fluency series. It teaches people to collaborate with AI effectively, efficiently, ethically and safely by using the 4D framework, whose four Ds are Delegation, Description, Discernment and Diligence. The course has 14 lessons and 1 quiz and runs 4 hours. Other AI Fluency courses, such as those for nonprofits, small businesses and students, apply the same framework to their own audiences.